# Console wizard or Admin API: two routes to the same Azure federation setup

Before an Azure managed identity can call the Claude API through Workload Identity Federation, three Anthropic resources must exist: an issuer for the Microsoft Entra tenant, a service account and a federation rule. There are two ways to create them, and the issuer and rule values do not change between them.

| | Claude Console wizard | Admin API |
| --- | --- | --- |
| Entry point | Workload identity page, **Connect workload**, **Microsoft Entra** tile | Requests carrying the same values |
| Token version | **Token issuer** selector | `issuer_url` value |
| `max_jwt_lifetime_seconds` | Created as `7500`, with no field to alter it | Sent as `86400` |

Whichever route you take, aim for this issuer, repeated once per Entra tenant you federate. Discovery mode works because Entra serves an OpenID Connect discovery document at that URL.

```json
{
  "name": "azure-prod-tenant",
  "issuer_url": "https://login.microsoftonline.com/<TENANT_ID>/v2.0",
  "jwks": { "type": "discovery" },
  "max_jwt_lifetime_seconds": 86400
}
```

Wizard users have two defaults to override. The **Token issuer** selector starts on v1, which serves tenants whose existing app registrations emit v1.0 tokens. If your Claude API audience registration issues v2.0 tokens, pick **v2.0 (login.microsoftonline.com)**. The second correction waits until the wizard finishes: open the **Issuers** tab at `platform.claude.com/keys/workload-identity` and raise `7500` to `86400`, or make that update with the Admin API.

Admin API users should remember that an issuer's own default lifetime is 1 hour, which rejects managed identity tokens.

On both routes, accepting `86400` extends the time during which a leaked Entra token can still be exchanged.